**Q: We call Claude through Amazon Bedrock. I assumed I could use `claude-sonnet-5-6` like our Claude API team does. Is that right?**

No, Bedrock has its own identifier. On Amazon Bedrock, the model ID for Claude Sonnet 5.6 is:

```text
global.anthropic.claude-sonnet-5-6
```

That ID is for the `bedrock-runtime` endpoint, which means the `InvokeModel` and `Converse` APIs. The shorter `claude-sonnet-5-6` is what your colleagues use on the Claude API, and it is also the ID on Claude Platform on AWS. Both of those AWS options can serve Claude Sonnet 5.6, so confirm which one your code calls: Amazon Bedrock's `bedrock-runtime` takes the ID that starts with `global.anthropic.`, while Claude Platform on AWS takes the plain one.